By default, the proxy of a Claude Enterprise MCP tunnel works with a set of private address ranges. You can swap those for your own list when installing with Helm. Work out the tightest IPv4 ranges that contain the servers in your routes, since narrow ranges protect against server-side request forgery. Put them in `values.yaml` at `gateway.config.upstream.allowed_ips`, where `upstream` is a sibling of `routes`. The defaults stop applying once that list is set.